**My Dockerfile has a RUN line that installs Claude Code, and the build just sits there forever. What should I change?**

Set a working directory before the line that runs the installer. Put a `WORKDIR` instruction first, pointing at `/tmp`, and the install command after it:

```dockerfile
WORKDIR /tmp
RUN curl -fsSL https://claude.ai/install.sh | bash
```

That is the first fix for a Claude Code install that hangs in Docker. The second applies if you build with Docker Desktop: raise the memory limit under **Settings > Resources** and rerun the build, since build containers share the memory allocated to the Docker Desktop virtual machine.